The report style guide for clinical-trial-forecast, Anthropic's skill that estimates a trial's probability of success, asks for one idea per sentence in the active voice with the actor named, as in "the sponsor registered" or "we estimate". Nominalisations, meaning actions turned into nouns, are replaced with verbs. Rhetorical questions are banned, and so are filler adverbs such as "notably", "critically" and "importantly". For every risk the guide applies one test: "can the reader say in one sentence what would go wrong in the trial?"